Priyanka builds a research assistant on the Claude Agent SDK. Her users keep one conversation open for hours, and the history keeps growing. She had started writing her own function to cut off the oldest half of the transcript, but that threw away decisions the user made early on.

The built-in `/compact` command handles this. A command in an Agent SDK session is something you run by starting the prompt string with `/<name>`, so she sends `/compact` as the prompt. It shrinks the conversation history by summarizing older messages and keeps the important context.

One condition applies: compaction works on an existing conversation, and that conversation must hold enough prior messages to summarize. Priyanka therefore sends the command inside a session that already has turns, never as the opening prompt of a new one.